Calls to the memory store endpoints of Claude Managed Agents, such as `GET /v1/memory_stores/{memory_store_id}/memories`, belong to a beta feature that persists agent memory between sessions, and the platform determines their required beta header. When those calls go to the Claude API, to Claude Platform on AWS, or to Claude Models on Google Cloud (Anthropic managed), the required header value is:

```
agent-memory-2026-07-22
```

On those three platforms it takes the place of `managed-agents-2026-04-01` for memory store calls and is not added beside it.